# Feasibility Sketch: Translating Museum Labels with Claude Haiku 5.5

A museum wants its German exhibit labels rendered for international visitors and is considering Claude Haiku 5.5 (`claude-haiku-5-5`).

**Can Claude handle the scripts?** Claude reads and writes most world languages that use standard Unicode characters. Performance differs from language to language: it is particularly strong in widely spoken ones and remains meaningful in those with fewer digital resources.

**What should the prompt say?** A translation between two specific languages should name both of them. For the Korean labels, the instruction is:

`Translate the user's message from German to Korean. Respond with only the translation.`

The closing sentence restricts the reply to the translated text. Each additional language gets the same instruction with a different target named.

**Which target languages deserve the closest review?** Anthropic publishes zero-shot scores on Global-MMLU, a multilingual knowledge benchmark, with each expressed as a percentage of the model's own English score. For Claude Haiku 5.5, the pair above sits at 97.4% for German and 97.0% for Korean. Spanish and Brazilian Portuguese are at 98.1%; Italian, French and Simplified Chinese at 97.7%; Japanese at 97.4%; Indonesian at 97.1%; Arabic and Hindi at 96.6%. The lowest three are Bengali (95.4%), Swahili (94.0%) and Yoruba (87.0%).

These numbers compare languages within Haiku 5.5 and are no ranking against other models. Gaps below roughly 1 percentage point are noise, so German, Korean and Japanese cannot be told apart here, whereas Yoruba clearly stands apart. In this plan the museum reviews sample labels in every language and gives Bengali, Swahili and Yoruba the largest samples.